Thirteen parts make up the cease-and-desist letter that Claude is told to draft when a user asserts IP rights through Anthropic's claude-for-legal repository. The letter begins with the sender's letterhead and date, a recipient block, a Re: line and an opening. Its middle covers the right, the infringing conduct, the legal basis, the demand and the deadline. It closes with consequences of non-compliance, a preservation demand, a reservation of rights and a signature block. This structure is set by the ip-legal plugin's `cease-desist` skill, in the send mode started with `/ip-legal:cease-desist --send`.